**Hand-rolled `net/http` call lost my retries**

*For one undocumented endpoint I wrote my own `net/http` request next to the Anthropic gem, and now I'm reimplementing auth and retries. Surely there's a better way?*

There is: the client's `request` method. In the Anthropic Ruby SDK, `anthropic.request` calls an undocumented endpoint while keeping the benefits of authentication, retries and so on. You supply the HTTP method and path, along with the query, headers and body:

```ruby
anthropic = Anthropic::Client.new
response = anthropic.request(
  method: :post,
  path: '/undocumented/endpoint',
  query: {"dog": "woof"},
  headers: {"useful-header": "interesting-value"},
  body: {"hello": "world"}
)
```

Swap in your own path and values, and the hand-written authentication and retry code can go.